**Steps to disable personal cloud environments for Claude Code across the org?**

You need the Owner role on a Team or Enterprise plan. There are three steps, in this order:

1. At **Organization settings > Cloud environments**, add or edit a shared environment for members. If self-hosted environments are available to your organization, you can use one instead.
2. At **Organization settings > Claude Code**, select that environment in the **Default environment** list.
3. Back at **Organization settings > Cloud environments**, turn off the **Allow members to create personal environments** toggle.

Step 2 can't be skipped, because personal environments can't be turned off without an organization default. The change can take a few minutes to apply. Have members push their work first: a session in a personal environment loses access to its files once it's idle.